**Write calls that run without a prompt in a Code session**

If Claude deletes a file or creates a mail filter through the local Microsoft 365 connector with no approval prompt, one possible cause is the session's mode. From Claude Desktop 20.12914.0, a Code session can call every write tool without asking, other than the eight send tools, `outlook_delete_event`, `outlook_respond_to_event`, and `outlook_set_vacation`, when it runs in bypass permissions mode.